**Q: I've always assumed the order of `#include` lines is just a matter of style. That's true for the Zoom Video SDK on Windows too, right?**

No. The Build Errors Guide in the Zoom plugin (in Anthropic's knowledge-work-plugins repository) marks include order as critical, because the Zoom Video SDK for Windows headers have dependency issues. It asks for an exact order: `<windows.h>` must be first, `<cstdint>` must be second because it supplies `uint32_t`, the standard library headers follow, and the four SDK headers come last.

```cpp
#include <windows.h>           // MUST be first
#include <cstdint>             // MUST be second (for uint32_t)

// Standard library
#include <iostream>
#include <string>
#include <vector>
#include <map>
#include <fstream>
#include <thread>

// SDK headers
#include "zoom_video_sdk_api.h"
#include "zoom_video_sdk_interface.h"
#include "zoom_video_sdk_delegate_interface.h"
#include "zoom_sdk_raw_data_def.h"    // For YUVRawDataI420
```

The last header, `zoom_sdk_raw_data_def.h`, is the one needed for the `YUVRawDataI420` class.